**Batch report script blocked by the SDK over output size**

*My nightly job asks Claude for very long reports. Once I set a big output limit, the Claude SDK refused the call. Is my value illegal?*

The likely issue is duration. A Claude SDK can refuse a non-streaming request that could run longer than 10 minutes, and a large `max_tokens` value can put a request in that category. Each SDK has its own threshold, listed under "Long requests" in the Claude documentation.

Switch the call to streaming and use the SDK's helper to collect the final message. Your nightly job doesn't need to display anything as it arrives: the helper hands you the completed message at the end, and you can keep the large `max_tokens` value.